The scope of Enterprise Frontier Safeguards (EFS) on Claude Platform is the entire workspace. EFS, which is in beta, gives eligible organizations Zero Data Retention, with encrypted prompts, responses, and model reasoning written to a bucket they own. From the moment it takes effect for a workspace, every request to every model there falls under it, and models that don't require data retention get no exemption. Data that Claude Platform features store for their own use, such as Files API uploads or Batch API results, remains outside EFS coverage.